The Catalyst by Zoho listing in the Claude marketplace refers to its plugin as "the Codex plugin." Under that name, the listing says, the plugin helps developers use Catalyst services directly from their coding workflow. Catalyst services are those of Catalyst by Zoho, which the same listing calls a full-stack development platform.